**The 20-second wait after an unclean shutdown**

For 20 seconds after an unclean shutdown, a self-hosted Claude Managed Agents server is still counted as running. An upgrade's migration is refused while servers from a different release are up, and the refusal leaves the database as it was. Go back to the upgrade step that stops running work, confirm that all servers are down, and allow for that delay. The log reports this case as `servers of another release are still running`.